A plant-identification app that wants Claude to look at a user's snapshot hands the image to the session in the standard way defined by Apple's Foundation Models framework. Translation into the Claude API's image format is done by the beta Claude for Foundation Models Swift package. The point to check is the choice of model: those with image input in their capabilities are the ones that declare the framework's vision capability.